**Our school uses OpenSciEd. If Claude differentiates one of those lessons, will it just copy the original student instructions onto the new worksheets?**

It is told not to. For copyright reasons, the science reference of the `k12-lesson-differentiation` skill, in Anthropic's anthropics/k12-teacher-skills repository on GitHub, instructs Claude not to reproduce student-facing text from the OpenSciEd (OSE) curriculum verbatim. The rule names three kinds of text drawn from OSE materials: investigation instructions, phenomenon descriptions, and CER (Claim, Evidence, Reasoning) prompts. The wording in the file is "do NOT reproduce OpenSciEd (OSE) student-facing text verbatim".